**Q: I installed `@zoom/appssdk` 0.16.26, so the `version` field in `zoomSdk.config()` is supposed to mirror the NPM package version, isn't it?**

It isn't. In the Zoom Apps SDK, the `version` parameter of `config()` states which SDK API version the app expects, and that is separate from the NPM package version. The migration guide in the Zoom plugin's zoom-apps-sdk skill recommends package version 0.16.26 or later, yet its example passes `'0.16'`:

```javascript
await zoomSdk.config({
  capabilities: [...],
  version: '0.16'  // API version, not NPM package version
});
```

According to the guide, declaring the expected API version helps Zoom maintain backward compatibility. It advises using the latest supported version, and its upgrade checklist includes updating this parameter if needed after an SDK upgrade.